**plugin-dev use case: building a database plugin**

The README of the plugin-dev plugin for Claude Code describes a database-plugin use case that draws on three skills in turn. Asking "What's the structure for a plugin with MCP integration?" brings a layout from plugin-structure. Asking "How do I configure an stdio MCP server for PostgreSQL?" brings the configuration from mcp-integration, the skill for Model Context Protocol servers. The request "Add a Stop hook to ensure connections close properly" gets its pattern from hook-development, which covers hook events such as Stop.